`anthropic-beta: managed-agents-2026-04-01` is the beta header sent in every example request for Get Session Thread, the endpoint that retrieves one thread of a Managed Agents session. It appears alongside `anthropic-version: 2026-10-21` on all three platforms shown: the Claude API, Claude Platform on AWS, and Google Cloud (Anthropic managed).

```bash
-H 'anthropic-version: 2026-10-21' \
-H 'anthropic-beta: managed-agents-2026-04-01' \
```